Without borders, nothing marks where one part of a valuation spreadsheet ends and the next begins. The cells run together, the file is hard to read and move through, it looks amateur, and it is not ready to go to a client. Drawing borders around every major section addresses these problems. Claude receives this formatting instruction from dcf-model, the skill for discounted cash flow (DCF) models that Anthropic publishes in its anthropics/financial-services repository.